Allowing the origin `https://pivot.claude.ai` in a gateway's CORS (cross-origin request) rules is only part of the setup, because the `authorization` header must be permitted too. The same gateway also has to take each member's token when it arrives as `Authorization: Bearer`. Both conditions apply to organizations that send prompts through a gateway and manage the Claude for Microsoft 365 add-in from the Enterprise Admin Console.